**Q: What keeps a multi-segment QuickDesign commercial from feeling like unrelated clips?**

Three connected layers do that work, according to the narrative-arc reference in the QuickDesign skill (anthropics/claude-plugins-community). The first is the reference image, the picture each segment is generated from, which locks identity, wardrobe, location aesthetic and lighting feel. The second is the `--reference-audio` flag, which locks the voice character across segments. The third is the narrative arc, a planned 3-beat storyline of open, reveal and close, which gives the cuts meaning. So the image governs how things look, the audio flag governs how the voice sounds, and the arc ties the segments into one story.